**Since IT locked down permission rules, Cowork keeps saying it can't write to my folder because it's "protected" or outside the connected folder. It's the folder I connected! What broke?**

The folder is probably fine, and the cause is likely the managed key `allowManagedPermissionRulesOnly`. Cowork sessions in the Claude Desktop app run on Claude Code, and Cowork supplies allow rules for a session's working folders, such as the one you connected. Once an administrator sets that key, file edits in those folders lose their pre-approval.

In a Cowork session that asks before edits, Cowork can't show the permission prompt. Claude therefore reports each write as blocked and cites a protected location or a path outside the connected folder. Your administrator can fix it by adding allow rules for those folders to the managed source that Claude Code selects on your machine.